**An MCP server moves to a new URL**

When an MCP server's address changes, the credential saved for it in a Claude Managed Agents (beta) vault cannot simply be edited to match. The same is true for a different secret name, token endpoint or client ID. These correspond to `mcp_server_url`, `secret_name`, `token_endpoint` and `client_id`, which are fixed at creation. The way forward is to retire the old credential and add a new one. Retiring it is called archiving, a step that purges the secret and releases the key so that a replacement can use it.